CORS permission for the server's origin is one of the identity provider settings behind console sign-in on a self-hosted Claude Managed Agents server. The application registered for the terminal login must allow cross-origin requests from that origin. Write the origin with no slash at the end, like `https://cma.example.com`. The redirect URI on the same application differs by one character, because it ends in a slash: `https://cma.example.com/`.